To support open research and inform public understanding, Anthropic may give select third parties, with journalists and external researchers as examples, access to data gathered from people in its studies, surveys, and interviews. Disclosure can also go to the recipient categories that the main Anthropic Privacy Policy lists ("How We Disclose Personal Data" / "Recipients"). The Supplemental Anthropic Interviewer Privacy Policy sets these terms for what it calls Study Participation Data.